A data engineer studying how Anthropic instructs its analytics agent has a specific question: when a request touches restricted data, is the agent supposed to show the rows, or do something else?

The warehouse skill skeleton in Anthropic's June 3, 2026 article "How Anthropic enables self-service data analytics with Claude" answers in its Technical Execution Guide, under PII protection (PII is personally identifiable information):

```
- **PII protection**: for restricted data, return the SQL for the user to run
  themselves — do not return results
```

Claude is told to hand over the query text and withhold the results, which leaves running it to the user. The condition is restricted data. The same skeleton also lists restricted/PII requests among the red flags to check first on every request.